**Switching modes only when the group order is unchanged**

An administrator may want a Claude Code managed settings mode switch to go through only if nobody has reordered the RBAC Groups in the meantime. In the beta Claude Code Managed Settings API, open to Claude Enterprise organizations only, this is done by echoing back the order as it currently stands. The request to `POST /v1/organizations/claude_code/managed_settings/configuration` then carries three body parameters: the new `mode`, the current `rbac_group_order` and the current `rbac_group_order_version`.

```json
{
  "mode": {"type": "organization"},
  "rbac_group_order": ["<first group>", "<second group>"],
  "rbac_group_order_version": "<current version>"
}
```